**The `workspace` variant and `workspace_id`**

In the Anthropic Terraform provider, the `workspace` variant appears under both `items.scope` and `items.source` of the `anthropic_beta_effective_spend_limits` data source. Its nested schema contains exactly one attribute, `workspace_id`, which is a read-only string. According to the schema, the value is the "Tagged ID of the workspace the spend limit applies to," and that wording holds for both blocks.

```text
items.scope.workspace.workspace_id    (String, read-only)
items.source.workspace.workspace_id   (String, read-only)
```